"Retrieval Augmented Generation", abbreviated RAG in lesson titles, is the section that follows Tool use with Claude in the Claude Academy course "Claude with Google Cloud's Vertex AI". After an introductory lesson, it teaches text chunking strategies, text embeddings, the full RAG flow and the implementation of that flow. The remaining lessons are BM25 lexical search, A Multi-index RAG pipeline, Reranking results and Contextual retrieval, followed by a quiz.